`next_page` is the opaque pagination cursor of the Claude Enterprise Spend Limits API. Two endpoints return it: `GET /v1/organizations/spend_limits/effective` and `GET /v1/organizations/spend_limit_increase_requests`. The first request returns up to `limit` rows along with a `next_page` cursor. Pass that cursor unchanged as the `page` parameter of the following request, and keep repeating until `next_page` is `null`.